A smart-home voice hub sends Claude a short greeting instruction plus many lengthy tool definitions for lights, blinds and thermostats. Its C# developer has only ever seen reuse markers placed on system text and wonders whether the tool descriptions must be pasted into that text to benefit.

They need not be. Prompt caching in the Claude C# SDK is controlled by a `CacheControl` property, and it exists in more than one place: on a `TextBlockParam`, on a tool definition as `Tool.CacheControl`, and at the top level of the request as `MessageCreateParams.CacheControl`. For the hub, `Tool.CacheControl` lets the marker sit on a tool definition itself.

On a text block, the marker looks like this:

```csharp
new TextBlockParam {
    Text = instructions,
    CacheControl = new CacheControlEphemeral(),
}
```

Whichever placement is chosen, `response.Usage.CacheCreationInputTokens` and `response.Usage.CacheReadInputTokens` show whether caching took effect.